**What a worker's AWS principal needs before it can serve sessions**

Two credential options exist for a self-hosted Claude Managed Agents (beta) worker on Claude Platform on AWS: requests signed with AWS IAM (SigV4), or an AWS-Console-generated API key. A Console-generated environment key is not a third option, because the AWS endpoint does not accept it. The identity that the worker runs as, its principal, also needs permission, and that comes from attaching a managed policy named `AnthropicSelfHostedEnvironmentAccess`.